Desmond, a web agency owner, intends to call his new skill "claude-site-audit" and has written a description that mentions an HTML tag in angle brackets. A colleague tells him that both choices break the rules and he wants to know which rules.

The security notes in Anthropic's Complete Guide to Building Skills for Claude forbid three things in connection with a skill's YAML frontmatter, the block of fields in SKILL.md:

- XML angle brackets (< >), which are a security restriction
- code execution in YAML, since safe YAML parsing is used
- skill names with a "claude" or "anthropic" prefix, because those are reserved

His name starts with a reserved prefix, and his description contains forbidden characters. Desmond renames the skill site-audit and describes the tag in words, with no brackets. His frontmatter attempts no code execution, so the remaining rule needs no change.